A developer at a property management company has an agent that drafts replies to maintenance requests, but it only runs on sample data on her laptop. To be useful, it has to be hosted on the company's Azure setup, tied into the way requests really get handled, and visible to the people responsible for it once it is live.

Those three needs match the outline of the on-demand webinar "Claude in Microsoft Foundry: Building agents for production" on claude.com. It walks through how to deploy Claude models in Microsoft Foundry, where they are generally available. It then covers connecting the models to real business workflows. Finally, it shows how to apply the governance and observability controls that production systems require. The webinar is meant for developers and architects who have finished experimenting and are ready for production on Azure.